A business unit head is impatient to send a letter to a vendor. The draft from the legal team reads smoothly, and she takes the bracketed notes scattered through it for boilerplate warnings that can simply be deleted.

The draft came from the Litigation Counsel Plugin (litigation-legal) in Anthropic's claude-for-legal repository, which places three inline markers in skill outputs and drafts:

```
[CITE: specific cite needed]
[VERIFY: specific fact]
[SME VERIFY: specific judgment call]
```

The plugin's README says of these markers: "They are not disclaimers — they are action items." Each names work still owed: an authority to fill or confirm, a fact to check, or a judgment for a subject-matter expert (SME) to review. A draft or triage with unresolved markers is not final, regardless of how polished it reads, so the letter waits until each marker is resolved.